**Four caps on project tags**

The limits on project tags (beta, Claude Admin API) apply at four levels:

| Level | Cap |
| --- | --- |
| Organization | 64 active tag keys |
| Tag key's list | 250,000 active values |
| Project, after a request | 16 tags |
| One request to set tags | 64 tag keys |

Two of these count more than they might seem to. The project cap includes tags whose tag key is archived, and the request cap includes tag keys named only for removal.